The platform team at an online furniture retailer has four chores on its board: keep in Git a record of what Claude loads in Slack, hand the returns team a new add-on during deployment, switch off an outdated one, and fix a typo inside another.

The first three belong to the Bundle plugins endpoints of the Claude Tag API, a beta for Claude Enterprise organizations only. A Claude Tag Bundle gives Claude tools in the Slack channels and workspaces it is attached to and can load plugins into Claude's sessions. Its plugins endpoints suit a version-controlled plugin list, giving a team a plugin from a pipeline, and stopping a plugin from loading in Slack.

The typo fix goes elsewhere. Uploading a plugin or changing what is inside it is done with the Plugins API, while the Bundle endpoints get and update which plugin IDs a Bundle holds.